Specification Enhancement Proposals (SEPs) in the Model Context Protocol (MCP) project come in four types:

- Standards Track: a new protocol feature or implementation, or an interoperability standard supported outside the core specification.
- Informational: a design issue or guidance for the community, with no new feature.
- Process: a process surrounding MCP, or a change to one.
- Extensions Track: a protocol extension.